Sign in with Claude (beta) lets people create an account in a third-party app using their Claude account, and those people don't have a password with the app. Because no password exists on the developer's side, the developer should give these users a way to recover their account. This belongs to planning for account changes.